**Q: I saw OpusClip listed among Anthropic's Claude Code customers. What does the company actually do?**

OpusClip is an AI video clipping platform. It takes long-form content and turns it into short-form social video, and more than 16 million creators and media companies use it, according to Anthropic's customer case study. That case study, titled "OpusClip builds its GTM engine with Claude Code," classifies the company as a startup in the software industry located in North America. GTM stands for go-to-market, and the story it tells is about OpusClip's B2B revenue team, which used Claude Code to build its own call intelligence, renewal automation, and customer dashboards.